A person who serves as an appointed representative of the Claude Code Action community at an event, online or offline, remains bound by the community's rules while doing so. The same is true of anyone sending from an official e-mail address or posting through an official social media account, since each counts as officially representing the community in public. This reach, on top of coverage of every community space, is defined under "Scope" in the Code of Conduct of Anthropic's anthropics/claude-code-action repository.